**In release notes drafted by Claude Opus 5.6, a customer quote floats on its own instead of sitting beneath its bullet point. What causes that?**

Missing indentation. When a bullet ends with a quote or a code block, Claude Opus 5.6 can leave the block unindented, and that splits one list into two. Anthropic's testing saw this most often when the model wrote messages through a tool. If it shows up in your output, add one line to the system prompt:

```text
When a quote or code block belongs to a bullet, indent it under that bullet so the list stays one list.
```

That instruction stopped the lists from splitting in Anthropic's testing.